**Reusing working image code to send PDFs to Claude**

A developer whose code already sends images to Claude through the Claude API has most of what is needed for PDFs. Almost all of that code carries over, and only the values that declare the kind of file need a functional change. Two values do that job in a content block, which is one item in a message's content list. The block type is `"document"` where an image uses `"image"`, and the media type is `"application/pdf"` where a PNG image uses `"image/png"`. With those values and a PDF file's data, the request uses Claude's PDF processing.